# Pre-merge checklist: does this commit widen the plugin's reach?

Run through this list before merging a change to a plugin that your Claude Enterprise organization distributes. The Plugins API gives each stored version a `reach` of `remote`, `privileged` or `contained`, and these items can move it upward.

**Moves the version to `remote`**

- [ ] The commit declares an MCP server, a CLI, or something that counts as one. This outranks every item below.

**Moves a non-`remote` version to `privileged`**

- [ ] A hook of any type was declared. Hooks that post to a URL are included.
- [ ] The plugin now declares settings that it applies to the member's app.
- [ ] `monitors/monitors.json` was added. It counts as a monitor, a background command that keeps running during a session.
- [ ] `.lsp.json` was added at the plugin root. It counts as an LSP (Language Server Protocol) server.
- [ ] Any file landed in a root-level `workflows/` folder. It counts as a workflow, a script that Claude Code can run.
- [ ] Some Markdown file, whether a skill, a command or anything else, pre-approves tools with `allowed-tools` frontmatter. Skip this box if the value is empty or names only `AskUserQuestion`, `TodoWrite` or `ToolSearch`.
- [ ] The body of a skill or command holds shell-command syntax, or text that an argument or plugin option can turn into it. Claude Code can run that command before sending the text to Claude.

**Notes for the reviewer**

Whatever runs or takes effect from the second group does so where the member's session runs, possibly the member's own computer. Some items can send data elsewhere from there.

Checking `components` does not replace this list. Monitors, LSP servers, workflows and app settings are absent from it, so a version with empty `components` can still be `privileged` or `remote`.